# Timeline: A Week-Long Translation Job on Claude Managed Agents

This timeline follows one session in Claude Managed Agents (beta) running in an Anthropic-managed cloud sandbox. A session is a running agent instance that performs a specific task.

**Monday.** A developer uploads a game's English text files and starts the session. Claude works with the built-in file operations: glob finds the string files, read opens them, and write creates the translated copies in the sandbox.

**Tuesday to Wednesday.** Work pauses while the developer waits for a list of approved character names. The conversation history, sandbox state, and outputs remain stored server-side.

**Thursday.** The developer sends the names, and the session resumes cleanly. Claude uses grep to find each old name in the translated files and edit to replace it.

**Friday.** The job is finished, yet the transcript remains. Transcripts persist until someone deletes them. The developer takes two separate steps through the API:

1. Delete the session.
2. Delete the uploaded English files.

Friday was a matter of convenience, as either deletion is available at any time.

**What the pause depended on.** Picking up again on Thursday was possible because sessions are stateful resources. That same property is why Managed Agents is not currently eligible for Zero Data Retention (ZDR). One exception exists: self-hosted Claude Managed Agents under Legacy ZDR, where the whole service runs on your infrastructure and you store the history, sandbox state, and outputs yourself. The cloud sandbox session in this timeline is outside that exception.